After a batch is created successfully, the 200 response from the Claude API's `POST /v1/messages/batches` describes the batch itself. Its identifier is `id` (for example `msgbatch_013Zva2CMHLNnXjNJJKqJ2EF`), and its state is `processing_status`, such as `"in_progress"`. Times are reported in `created_at`, `expires_at`, `ended_at`, `archived_at` and `cancel_initiated_at`. Requests are tallied in `request_counts` as `canceled`, `errored`, `expired`, `processing` and `succeeded`, and `results_url` gives the results location once processing ends. The JSON object labels itself with `type: "message_batch"`.